An agency that runs a separate workspace for each client has one service account added to dozens of them. Hana, who maintains the agency's reporting job, noticed that her request for the account's workspaces comes back in small batches, and she wants fewer round trips.

She is seeing the default page size of List Workspaces For Service Account, a beta Claude API endpoint. Its optional `limit` query parameter sets the number of results per page. The default is 20, the minimum is 1 and the maximum is 100. Asking for the largest page looks like this:

```bash
curl "https://api.anthropic.com/v1/organizations/service_accounts/$SERVICE_ACCOUNT_ID/workspaces?limit=100" \
    -H 'anthropic-version: 2026-10-21' \
    -H "Authorization: Bearer $ANTHROPIC_API_KEY"
```

The bearer value must be an OAuth access token with the `org:admin` scope, not an Admin API key. Beyond 100 results, Hana follows the `next_page` cursor.